Aisha inherited a customized chat bot from a colleague who left the company. To see which lines he changed, she needs the original sample code as it stood before it was relocated, but the folder it came from now holds a notice of the move.

Her bot derives from the Slack × Claude Managed Agents app, an example built on Anthropic's hosted runtime for stateful, tool-using agents. The app now lives in `anthropics/claude-quickstarts`. The last version of the code that lived in `anthropics/claude-cookbooks` is at commit `a97b9a2`, in the `managed_agents/slack` directory. A commit is a saved snapshot of a repository, so this link shows the directory as it was at that point:

```
https://github.com/anthropics/claude-cookbooks/tree/a97b9a2dc300635f0c26b5e05d0b54bbe0279ee5/managed_agents/slack
```

Aisha can compare her colleague's files with that snapshot.